A nightly job for a library catalog is supposed to message an agent and record the reply. The developer copied in `ant beta:sessions connect`, which he uses at his desk, but the job has no interactive terminal.

That `ant` CLI command attaches a terminal to a Managed Agents session and needs an interactive one, except with `--web`, which serves a browser viewer. Scripts should use `ant beta:sessions:events stream` and `ant beta:sessions:events send` instead. The stream delivers only events emitted after it opens, so it goes first (this pattern needs `ant` 2.14.1 or later):

```sh
exec {stream}< <(ant beta:sessions:events stream --session-id "$SID" --format jsonl)
sleep 1
ant beta:sessions:events send --session-id "$SID" \
  --event '{type: user.message, content: [{type: text, text: "Summarize X"}]}'
```

The script then reads events from `$stream`. Application code that must reconnect after drops or react to tool use belongs in the SDK.